**What is a BetaManagedAgentsMemoryStoreResource?**

*Going through the types for the Claude API's Managed Agents beta, I ran into `BetaManagedAgentsMemoryStoreResource`. Long name! What does it stand for, and where would I actually get one back?*

That object represents a memory store attached to an agent session. One place you receive it is the beta Get Session Resource endpoint, which fetches a single resource of a session:

```
GET /v1/sessions/{session_id}/resources/{resource_id}
```

When `resource_id` refers to the session's memory store, this is the object type in the response. It is one of three that the endpoint can return; the other two are `BetaManagedAgentsGitHubRepositoryResource` and `BetaManagedAgentsFileResource`.